# Questions and Answers on Reading the TRES Contacts Workbook

The `tres-export-3rd-party-contacts` skill in the TRES Finance plugin for Claude Code produces an XLSX workbook of third-party addresses. These questions concern what is in it.

**Which addresses are listed?**
They come from the GraphQL query `accountTxsSummary` run with `identificationState: "UNIDENTIFIED"`. The TRES UI draws on this same query for the "Unidentified Addresses" tab under Accounts. It returns external counterparties that are still unnamed and excludes the organization's own wallets.

**Which tab do I edit?**
Names and tags go in "Contacts", the import-ready sheet that matches the TRES contacts template and is imported back into TRES afterwards. The other tab, "Address details", shows network, transaction counts and fiat volumes as clues to who owns each address.

**Does the network value come from TRES?**
No. The API has no network field in its response, so the skill infers the value from the address format on a best-effort basis. An address that fits no rule is labelled "Unknown".

**Why does a row say "EVM" instead of naming a chain?**
A 42-character hex address beginning with `0x` could belong to Ethereum, Polygon, Arbitrum, Base, Avalanche, BSC or another EVM-compatible chain. The label is broad on purpose.

**How are Tezos, Tron, Bitcoin, XRP Ledger and Stellar recognized?**
Tezos addresses begin with `tz1`, `tz2` or `tz3`, and `KT1` gives "Tezos (contract)". Tron needs a leading `T` and 34 base58 characters. Bitcoin covers `bc1`, `1` or `3` at 25–62 characters. XRP Ledger is `r` at 25–35 characters, and Stellar is `G` at 56 characters.